**Q: We want our Enterprise Frontier Safeguards data kept in our own Google Cloud Storage bucket. Do I just make a bucket first?**

No, the bucket comes second. Customer-owned storage, part of the Enterprise Frontier Safeguards (EFS) beta, keeps a workspace's Sealed Safety Data in a bucket in your own cloud account. On Google Cloud Storage, step 1 is reviewing your Google Cloud organization policies. They have to let the setup file, a Terraform file that you download from the Claude Console, create its resources and give Anthropic access to the bucket.

Step 2 is creating and testing the bucket, and the Terraform file does the creating for you. If a policy such as domain-restricted sharing blocks the grants to Anthropic, the apply stops with an error.